**`command` for a compiled Go MCP server in Claude for Desktop**

`command` is the only field that the compiled Go weather server needs in `claude_desktop_config.json`, Claude for Desktop's configuration file for Model Context Protocol (MCP) servers. Its value must be the absolute path to the binary. The macOS/Linux entry below tells Claude for Desktop that a server named "weather" exists and that it launches by running that binary. Running `pwd` on macOS/Linux, or `cd` in Windows Command Prompt, from the project directory reveals the absolute path.

```json
{"mcpServers": {"weather": {"command": "/ABSOLUTE/PATH/TO/PARENT/FOLDER/weather/weather"}}}
```